An on-call operations engineer notices a single slow event in a day of otherwise clean traffic. Tracing it could take longer than the fault seems to be worth, and she is tempted to close the ticket. She asks a colleague whether anyone actually chases anomalies that rare.

The South African bank Capitec does, according to Anthropic's customer story about it. The story reports that faults Capitec's engineering team would once have left alone now get investigated. Its example is a day on which one message out of a billion was delayed by three seconds. Claude Code, the coding agent that Capitec's engineers use, mapped the environment and found the cause. The story presents this as part of a change in engineering pace at a bank where, by Group CIO Andrew Baker's account, audits, support and uptime used to take seventy percent of the team's time.